Staying on a Claude 4.x model does not rule out responses that conform to a JSON schema. A service pinned to `claude-sonnet-4-6` or `claude-haiku-4-5-20251001` can send a schema with its request and read the resulting fields in code. So can one that uses a 4.x Opus model, namely `claude-opus-4-5-20251101`, `claude-opus-4-6`, `claude-opus-4-7` or `claude-opus-4-8`. These six are the 4.x models supported by the stable Claude Platform feature structured outputs.